# Adding settings to a Claude Code plugin, in sequence

The plugin-settings skill in the plugin-dev toolkit lays out a seven-step workflow for making a Claude Code plugin configurable. The settings end up in a file at `.claude/plugin-name.local.md` under the project root, with YAML frontmatter for the structured values and a markdown body for prompts or additional context.

1. **Schema.** Design the settings schema by deciding which fields exist, what types they have and what their defaults are.
2. **Template.** Create a template file in the plugin documentation.
3. **Git.** Add a gitignore entry for `.claude/*.local.md`.
4. **Parsing.** Implement settings parsing in the plugin's hooks or commands.
5. **Quick exit.** Use the quick-exit pattern, which checks that the file exists and checks the `enabled` field.
6. **README.** Document the settings in the plugin README, with the template included.
7. **Restart notice.** Remind users that changes require a Claude Code restart.

Across these steps, the skill's advice is to keep the settings simple and to provide good defaults for the case where the settings file doesn't exist.

Three working files in the skill's `examples/` directory relate to this work. `example-settings.md` is a template settings file, the kind of file that step 2 calls for. `read-settings-hook.sh` is a hook that reads settings and uses them, which is the subject of step 4. `create-settings-command.md` shows a command that creates the settings file.